Idle cleanup in self-hosted Claude Managed Agents deletes a session's `/workspace` files once the session has been idle for a set time. Every rollback to an older release calls for turning it off, using `dispatcher.retentionDays` set to `0` on Kubernetes or `CMA_SANDBOX_WORKSPACE_KEEP=0` on Docker Compose. For as long as it remains off, idle sessions keep their files, so monitor your disk space until you put the limit back.